Finishing a demo on Claude Managed Agents leaves three things to tidy up: the session, its environment and the agent. In the Claude Cookbook example for MongoDB Atlas, cleanup begins only after the session has reached idle status. Each resource is then retired by passing its ID to a beta method of the Anthropic Python SDK: `client.beta.sessions.archive`, `client.beta.environments.archive` and `client.beta.agents.archive`.

```python
# after the session is idle
client.beta.sessions.archive(notes_session.id)
client.beta.environments.archive(notes_env.id)
client.beta.agents.archive(notes_agent.id)
```